Before setting subscription tiers for a chess-coaching service, its developer needs a per-token cost table and wonders whether Claude Mythos 5.2 needs a separate column from Claude Fable 5.2.

One column covers both, because the two models have identical prices. In USD per million tokens (MTok):

| Item | Price |
| --- | --- |
| Base input | $8 |
| 5-minute cache write | $10 |
| 1-hour cache write | $16 |
| Cache read | $0.20 |
| Output | $40 |

As an example, a month with 10 million uncached input tokens and 2 million output tokens comes to $80 plus $80, or $160. The $0.20 cache-read figure belongs to these two models and shouldn't be reused for others. Claude Mythos 5.2 is limited to organizations verified through Anthropic's verification programs.